For months, a greenhouse operator's irrigation agent called a weather provider from scripts, using a key stored as a secret that Anthropic filled in on outgoing requests. Now the team wants those scripts to run on a machine at the greenhouse and asks whether the key comes along.

It doesn't yet. In Claude Managed Agents (beta), that mechanism is a vault `environment_variable` credential, and the secret is substituted at Anthropic-managed egress, the point where traffic leaves the container. A `cloud` environment has such a point, so the credential is supported there. In a `self_hosted` environment egress belongs to the developer, which leaves Anthropic nowhere to substitute the value. Self-hosted sessions have two alternatives: MCP credentials, or a host-side custom tool through which the team's own code makes the weather call.